**Q: Am I right that CRED picked Claude over other models mainly because of how it handles programming?**

Yes. CRED, the Indian fintech platform, ran an evaluation process that led it to select Anthropic's Claude models over alternatives, and programming was the reason it gave. The team's words, quoted in Anthropic's customer story on CRED, were: "We chose Anthropic's Claude models for their performance in programming-related tasks." That criterion matched the need behind the search, since CRED's engineering team wanted an agentic coding solution that would accelerate development cycles while maintaining the quality standards essential for financial services.